**Chess standings with no players in them**

After each tournament, a chess club's Python script has Claude read the arbiter's write-up and fill a Pydantic model whose `points` field is a `dict[str, float]` from player name to score. The call succeeds, the other fields are filled, and `points` is `{}`.

The cause lies in how dictionary fields meet structured outputs in the Claude API. The SDKs send a dictionary field, such as `dict[str, float]` in Python or `z.record()` in TypeScript's Zod, as an object with no keys. It comes back as `{}` and no error is raised.

One fix is to list the keys, which works when they are known in advance. Player names change every event, so the other fix fits: an array of `{key, value}` items.

```json
{
  "type": "array",
  "items": {
    "type": "object",
    "properties": {"key": {"type": "string"}, "value": {"type": "number"}},
    "required": ["key", "value"],
    "additionalProperties": false
  }
}
```